Lucía maintains a reporting script for a hotel group that asks Claude to write database queries. The script she inherited grabs the first item of each reply and assumes that the answer is there.

That assumption is unsafe. A Claude API response holds its output in `response.content`, a list of blocks that each have a `type`, and current models may return a leading thinking block before the text. The Claude Cookbook guide "Text to SQL with Claude" (September 23, 2024), which calls `claude-sonnet-5-5` through the `anthropic` Python SDK, therefore reads blocks by type and not by position:

```python
from anthropic import Anthropic

client = Anthropic()
prompt = "..."  # instructions, schema and question

response = client.messages.create(
    model="claude-sonnet-5-5",
    max_tokens=1000,
    messages=[{"role": "user", "content": prompt}],
)
result = "".join(block.text for block in response.content if block.type == "text").strip()
```

The expression keeps blocks whose `type` is `"text"`, joins their text, and trims surrounding whitespace. Lucía swaps it in for her first-item lookup.